A procurement lead reads an automated alert saying a supplier contract can be cancelled until the end of next month. She plans to wait three weeks before sending notice, and asks in-house counsel whether the date can be trusted.

Not yet. The alert came from Renewal Watcher, the managed-agent template in Anthropic's anthropics/claude-for-legal repository, and its README warns that cancel-by dates and renewal terms pulled from contract metadata can be wrong. Metadata in the CLM, the contract management system, drifts from the executed documents in three named ways: amendments get signed and not re-ingested, effective dates vary from signature dates, and auto-renewal mechanics are sometimes mis-tagged. The README's rule is that before a computed deadline is relied on for a termination or renewal decision, a licensed attorney verifies it against the signed agreement and any amendments. Counsel should therefore pull those documents before she plans around the date.